**`blocking because Git Bash wasn't found` in Claude Code**

`blocking because Git Bash wasn't found` is text that can be included in a Claude Code hook error message in the transcript. It tells you three things. You are on Windows, Claude Code didn't find Git Bash, and a hook that failed or timed out blocked the tool call. Hooks are user-defined handlers, such as shell commands, that Claude Code runs at specific points in its lifecycle.